A credential passed in code to the Claude SDK outranks the `ANTHROPIC_API_KEY` environment variable. If a program supplies a credential to the SDK while that variable is also set, the SDK uses the one from the program. `ANTHROPIC_API_KEY` in turn comes ahead of a CLI sign-in and Workload Identity Federation. These are only part of the full credential precedence order, which also includes the `ANTHROPIC_AUTH_TOKEN` variable.